To specify an agent tool ahead of coding it, a builder answers eight questions. What does the user want when the tool is called? How is it described to the agent? Which inputs does it take, by name, type and notes? Which APIs does it wrap? What preconditions does it check, and what message comes back on failure? What does it return? Does it change something? What does it replace? Each question is a field of `skill/templates/tool_spec.md`, the tool spec template in Anthropic's single-agent-loop-kit repository on GitHub.